**Running zero-delay timers in a Claude Code mod test**

Hana splits a long job in her Claude Code mod, plugin code whose hooks handle events, into steps. Each step schedules the next with a zero-delay `$.clock.after` call, and the last shows a toast. She wants her TypeScript test to run the steps while the time stays where it is.

`await clock.settle()` on the mock clock, the test-controlled clock in `claude-code/testing`, fits this case. It runs timers that are already due, including a chain of zero-delay calls, and leaves the time unchanged:

```typescript
const clock = mock.clock(on)
const toasts: string[] = []
on('ui.toast', ($, e) => {
  toasts.push(e.text)
  return { value: undefined }
})

await $.command.run({ command: 'index', args: '' })
await clock.settle()
expect(toasts).toEqual(['Indexed'])
expect(clock.now()).toBe(0)
```

For timers due later, `await clock.advance(1000)` moves the time forward instead.